**Once brand discovery finishes in the Brand Voice plugin, what happens next?**

The discover-brand skill, part of Tribe AI's Brand Voice plugin for Claude Cowork, tells Claude to present the discovery report first and then offer four next steps. A discovery report is the structured output describing the brand materials found on connected platforms such as Notion, Google Drive or Slack. The four options are:

1. Generate guidelines now.
2. Resolve open questions first.
3. Save the report.
4. Expand the search.

These choices come only after the report has been shown, so the user has already seen the sources analyzed, the key brand elements, any conflicts and the open questions before picking a path.